Add RBAC Group Member in the Claude API can be called with curl. The request places the RBAC Group's ID in the URL through `$RBAC_GROUP_ID`, authenticates with `$ANTHROPIC_API_KEY` as a Bearer token, and sends the User's ID as `user_id`.

```bash
curl https://api.anthropic.com/v1/organizations/rbac_groups/$RBAC_GROUP_ID/members \
    -H 'Content-Type: application/json' \
    -H 'anthropic-version: 2026-10-21' \
    -H "Authorization: Bearer $ANTHROPIC_API_KEY" \
    -d '{
          "user_id": "user_01WxYzAbCdEfGhJkMnPqRsTu"
        }'
```

The call is available to Claude Enterprise organizations only and cannot modify groups provisioned by an identity provider (source type `"scim"`).